The High-Volume Meeting Platform use case in the partner-built Zoom plugin for Claude defines a two-step fallback for errors from the Zoom REST API. A `429` response (too many requests) or a `5xx` response (a server error) is first retried with jitter, meaning a randomized variation in the wait between attempts. After that, the request is queued for a delayed retry.